While tidying the Claude access configuration for a real estate listing writer on Azure, a developer notices the tenant ID appears twice, once in a URL and once in a matching condition. He plans to delete the second as a duplicate.

It is worth keeping. In Workload Identity Federation with Microsoft Entra ID, the federation issuer is Anthropic's record of the token issuer, and its URL, such as `https://login.microsoftonline.com/<TENANT_ID>/v2.0` for v2.0 tokens, already pins the tenant. The federation rule, which matches token claims, can also set `claims.tid` to the tenant ID.

That second check is defense in depth. If someone later edits the issuer record, the `tid` match guards against the configuration drift. It does not identify a workload by itself, so the rule still needs an exact `oid` match.